# The Wire Copy and the Working Copy

An application on the Claude API usually handles each message in two roles. It acts on the message, and it sends the message back as history. Under preserved thinking, where a `thinking` block's `signature` records the conversation that preceded it, these roles need separate copies. The working copy may be cleaned and reshaped. The wire copy, the JSON that was sent or received, stays fixed.

Tool calls show the idea most clearly. This Python fragment normalizes a path for execution and leaves the received block alone:

```python
import copy

def run_tool(block, execute):
    args = copy.deepcopy(block["input"])   # working copy
    args["path"] = args["path"].strip()
    return execute(args)                   # block["input"] is replayed as received
```

Had the function edited `block["input"]` itself, the next request would carry a normalized input, diagnosed as `tool_use_rewritten`. Trimming or clearing a `tool_result` that was already sent is the matching mistake on the result side, `tool_results_rewritten`. Both have the kind `blocks_modified`.

The damage spreads when the entire history passes through the application's own message model. Interior whitespace shifts, numbers are formatted differently, keys are coerced and text is trimmed. The pattern is `reserialized`, also `blocks_modified`, and a diff shows many small `changed at char N` lines across messages and block types. Typical sources are `from_dict`/`to_dict`, JSON re-encoding of history and `.strip()` on content. The remedy is to persist the wire JSON and replay it, never rebuilding messages from domain objects.

Thinking text has its own error. If a store truncates, summarizes, re-wraps or reformats it, the API answers with `thinking_modified`, a separate 400 stating that the block "cannot be modified". Thinking blocks are therefore stored and replayed byte for byte.